**My MacBook is stuck on macOS 13. Will Claude's quick entry work on it?**

Mostly. Quick entry, the Claude Desktop feature for reaching Claude from any app, requires macOS 12 or later, so macOS 13 qualifies. You'll be able to open it with the Option key shortcut, type messages, capture screenshots, and share application windows. Voice dictation is the exception: it requires macOS 14 or later, so that part won't be available on your machine. Whichever version you run, Claude Desktop must be installed and running. It can stay in the background, and you don't need its window visible.